A grant-writing tool for nonprofits has its agent gather funder data in the background. The developer plans to send a short message every so often, hoping each one resets whatever caps apply to a single turn.

That won't work in Claude Managed Agents with async tools (beta, header `managed-agents-2026-04-01`). The agent makes its tool calls from scripts, and a turn lasts until no script is open, unless a stop, such as the session's budget, ends it first. One turn can therefore take in several messages.

While the data-gathering script is still open, any message that the agent reads continues the current turn. The limits on a turn go on counting across all of those messages. Plan the background work and the conversation around it as one turn that shares those limits.